**Q: Is the Anthropic Terraform provider stable? Can I skip pinning and let it float to latest?**

Pin it. The `anthropics/anthropic` provider is in beta, and breaking changes are expected. Put a version constraint on a minor version in your root module (the top-level Terraform configuration):

```hcl
terraform {
  required_providers {
    anthropic = {
      source  = "anthropics/anthropic"
      version = "~> 0.3.0" # replace with the newest minor version on the Registry
    }
  }
}
```

Treat `0.3.0` as an example of the form. Before you write the constraint, look up the provider on the Terraform Registry and use the newest minor version listed there. The `version` line belongs in the root module only, so child modules that use the provider leave it out.